When a video is built from several Seedance 2.0 reference-to-video (R2V) segments, each segment's prompt should state how the shot is composed when it begins: wide, medium, close or over-shoulder. Arcs of camera movement, including slow zoom-ins, pull-backs and static holds, are meant to stay out of the prompt. That guidance comes from `first-frame-not-camera-motion.md`, a reference file shipped with the QuickDesign skill in the GitHub repository anthropics/claude-plugins-community.